Java's `.errorType()` and Go's `.Type()` are methods, so each needs parentheses when called on a Claude API SDK error. Both return the API error type string, for example `"rate_limit_error"`. These two SDKs differ from the Python, TypeScript, Ruby and PHP SDKs, where the same string is a property named `.type` and is read without a call.